**`system` versus `system.message`: which one sets what**

`system` is a field on a Claude Managed Agents (beta) agent definition, and it sets the top-level system prompt. C# and Go spell it `System`, and Ruby spells it `system_`. `system.message` is something else: an event sent to a session on a supported model. The server appends the event's content to the session's system context as a `role: "system"` turn. The prompt from the agent definition isn't replaced when that happens.